`Authorization: Bearer <token>` is the header form that authenticates a direct HTTP request calling Claude on the Claude API. The token may be an access token or a Developer API key.

```http
Authorization: Bearer <token>
```

A request must carry this header unless it sets `x-api-key`. That second header is optional and exists as a legacy fallback. It accepts a Developer API key only, so an access token does not go in it.